bedrock-mantle and bedrock-runtime are two endpoints of Amazon Bedrock. The Amazon Bedrock ID given for a Claude model is normally its ID on bedrock-mantle. When Bedrock serves a model on bedrock-runtime only, the model is listed by its inference profile ID instead. Separately, Bedrock offers a routing choice for Claude Sonnet 4.5 and later: global endpoints use dynamic routing, and regional endpoints provide guaranteed data routing.